**Question:** Finance wants our Claude fine-tuning for legal summaries booked as a single one-off task. Is that how it works in practice?

**Answer:** Plan for it as ongoing work. Fine-tuning, which retrains Claude on a dataset of legal documents and corrected summaries, is not a one-time process. While Claude continues generating summaries, you note the new cases where it underperformed and add them as further examples, refining its capabilities each round. This continuous feedback loop is what, over time, yields a model highly specialized for your legal summarization tasks. The retraining is currently available only through Amazon Bedrock, so each round of fine-tuning takes place there.